Mei, a platform engineer at a hospital supply company, is setting up a nightly job that reads the labels on her organization's Claude projects. The job only reads and never changes anything. She has to ask the organization's administrator for a credential and wants to name exactly the right one.

For the Get Project Tags endpoint of the Claude Admin API, `GET /v1/organizations/apps/projects/{claude_project_id}/tags`, the accepted credential is an organization-level Admin API key that carries the `read:project_tags` scope. Mei's request to the administrator should state both parts: the key is an Admin API key at the organization level, and its scopes include `read:project_tags`. In a curl call the key goes in the header `Authorization: Bearer $ANTHROPIC_API_KEY`. The project tags API is in beta for eligible Claude Enterprise organizations.